**Q: To inventory all our Compliance Access Keys, do I have to call the Compliance API settings endpoint for each linked organization and merge the `api_keys` arrays?**

Usually one call is enough. In the effective organization settings response, `api_keys` lists every Compliance Access Key configured for your parent organization. The array is identical no matter which linked organization you put in the path, so merging would only produce duplicates. Query any one linked organization at `/v1/compliance/organizations/{org_uuid}/settings` and read the array from there.

There is one exception, and it depends on the key you authenticate with. A key for one organization sees only that organization's keys in `api_keys`. For a complete inventory across the parent, make the request with a key that covers the parent organization.